**Python: attaching an S3 path when creating a session**

*Could someone show actual Python for this? I want to create a Managed Agents session on my self-hosted environment and tag it with the location of its input file.*

Pass a `metadata` dictionary to `client.beta.sessions.create` in the Python SDK. Here, `client` is your Anthropic client, and `agent` and `environment` are the agent and self-hosted environment you already have:

```python
session = client.beta.sessions.create(
    agent=agent.id,
    environment_id=environment.id,
    metadata={"input_file": "s3://my-bucket/data.csv"},
)
```

This records the reference on the session and does not move `data.csv` anywhere. Claude Managed Agents (beta) leaves staging to you on self-hosted sandboxes. Your spawn script fetches the session through `GET /v1/sessions/{session_id}`, reads `input_file` from `metadata`, and puts the file in the working directory ahead of any tool run.